**Q: Layout of the anthropics/skills repo? Where do I look for what?**

Anthropic's anthropics/skills GitHub repository, which holds its implementation of skills for Claude, lists three locations in its README under the heading "Skill Sets":

- `./skills` contains the skill examples, covering Creative & Design, Development & Technical, Enterprise & Communication, and Document Skills.
- `./spec` contains the Agent Skills specification.
- `./template` contains a skill template.

Someone who wants example skills to read goes to `./skills`, someone who wants the specification goes to `./spec`, and someone starting a new skill can begin from the template in `./template`.